**Listing an MCP server that is published on PyPI**

When a Model Context Protocol (MCP) server ships as a PyPI package, the package must be on the official index, `https://pypi.org`, since the MCP Registry supports no other PyPI registry at present. The MCP Registry itself remains in preview. In `server.json`, the package entry names the package through `identifier`, for instance `database-query-mcp`, and sets the type to `pypi` through `registryType`:

```json
"registryType": "pypi",
"identifier": "database-query-mcp"
```